**Fields of a skill in the List Skills example response**

The example 200 response of List Skills (`GET /v1/skills`, a beta endpoint of the Claude API) shows seven fields on each skill in the `data` array: `id`, `created_at`, `display_name`, `latest_version_id`, `source`, `type` and `updated_at`. The `type` value is `"skill"`, and `source` is an object with its own `type` key.

```json
{
  "data": [
    {
      "id": "skill_01JAbcdefghijklmnopqrstuvw",
      "created_at": "2024-10-30T23:58:27.427722Z",
      "display_name": "display_name",
      "latest_version_id": "latest_version_id",
      "source": {
        "type": "custom"
      },
      "type": "skill",
      "updated_at": "2024-10-30T23:58:27.427722Z"
    }
  ],
  "next_page": "next_page"
}
```